# How long does a local session transcript last? Three Compliance API scenarios

A local session transcript records a session on a user's machine, and the Claude Compliance API can return it until its retention period ends. That period depends on the organization's configuration.

| Organization | Configuration | Transcript lifetime | Who controls it |
| --- | --- | --- | --- |
| A | Defaults | 6 years | Anthropic |
| B | Finite custom conversation retention period | The custom period | The organization |
| C | HIPAA readiness enabled | 30 days | Not set by a custom period in this scenario |

**Organization A** has 6 years for these transcripts, the same span that Anthropic sets for Activity Feed records. If its audit or legal-hold horizon for this data exceeded 6 years, it would export both Activity Feed pages and local transcripts to its own archive at ingestion.

**Organization B** picked a period below 6 years, and that shorter period is the one in force. Should it lengthen the period afterward, transcripts that already expired stay gone. Any transcript needed past the period has to be exported before it expires.

**Organization C** has the 30-day limit that applies wherever HIPAA readiness is enabled.

**Don't apply this table to other data.** Chat, file and project content follows the organization's claude.ai retention policy unless a user deletes it sooner; if an eDiscovery horizon is longer than that policy, export chat and file content before the window expires. The organization also controls Claude Tag session transcripts. Other remote (cloud) session transcripts are controlled by users by default, with the organization's retention policy additionally covering sessions that Claude starts from a chat.